An answer that ends abruptly may have run into the request's `max_tokens` limit, the third argument of `MessageCreateParams::new` in the Claude API's Rust SDK (in beta). Raising that value is the fix. The sign of truncation is `message.stop_reason` equal to `Some(StopReason::MaxTokens)`, usually handled next to the refusal case, with `message.text()` printed only in the `_` arm.

```rust
match message.stop_reason {
    Some(StopReason::MaxTokens) => eprintln!("Cut off: raise max_tokens"),
    Some(StopReason::Refusal) => eprintln!("Refused: {:?}", message.stop_details),
    _ => println!("{}", message.text()),
}
```